# Code review: Python image upload for Claude on Vertex AI

The submitted change builds message content for a request to Claude on Google Cloud's Vertex AI. It is reviewed against the image rules in Claude Academy's Vertex AI course.

```python
with open("image.png", "rb") as f:
    image_bytes = f.read()

content = [
    {"type": "image",
     "source": {"type": "base64", "media_type": "image/png", "data": image_bytes}},
    {"type": "text", "text": "What do you see in this image?"}
]
```

**Approved: block structure.** An image block sits alongside a text block in one user message, and its `source` holds `type`, `media_type` and `data`. That is the right shape for a PNG.

**Blocking: the data is not encoded.** `f.read()` returns the raw file contents, but images can be included as base64 encoding only. Encode the bytes and decode them to a UTF-8 string:

```python
import base64

with open("image.png", "rb") as f:
    image_bytes = base64.standard_b64encode(
        f.read()
    ).decode("utf-8")
```

**Blocking: size is checked at the wrong point.** The pull request description says files are screened by their size on disk. The 10MB per-image maximum is measured after base64 encoding, so the check belongs on the encoded string.

**Follow-up: batch uploads.** A planned feature will attach many photos to one conversation. Two limits matter there. A single request holds up to 100 images, counted across all messages and not only the newest one. The dimension cap also tightens: height or width may reach 8000px when one image is sent, but only 2000px when multiple images are sent. Please validate both before that feature ships.